Letting Anthropic reach your bucket takes different resources on different clouds, all created by you in your own account. If the bucket is on Google Cloud Storage, you set up custom roles together with grants to Anthropic's accounts, the grants being what provides access. If it is on Amazon S3, roles provide it. This provider-specific access setup belongs to customer-owned storage under Enterprise Frontier Safeguards (EFS), which is still in beta.